`allOf` is supported in Claude structured outputs (JSON outputs and strict tools), apart from two uses that return a 400 error. The first is a set of schemas that conflict, for example by declaring different `type` values. The second is an `allOf` with two or more schemas in which one directly contains `$ref`, `anyOf`, or `allOf`. Some rules differ on Claude 5.5 and earlier models. This fragment shows the conflict case:

```json
{ "allOf": [{ "type": "string" }, { "type": "integer" }] }
```